Greta, who organizes a community choir, worries that the answers on her hall booking form will print on top of each other or be squeezed into spaces that are too tight. She asks if anything catches that before the finished PDF is produced.

The pdf skill in the anthropics/skills repository has a check for it. Its FORMS.md tells Claude to validate `fields.json`, the file of bounding boxes (rectangles marking labels and entry areas), before filling a non-fillable form:

```
python scripts/check_bounding_boxes.py fields.json
```

The script looks for intersecting bounding boxes, which would cause overlapping text, and for entry boxes that are too small for the font size. The step appears in both Approach A, which uses coordinates extracted from the PDF structure, and Approach B, which estimates them from page images. Claude is to fix any reported errors before filling.